To connect Claude Code to a JFrog Platform for managing, securing and governing a software supply chain, run the following install command:

```
claude plugin install jfrog@claude-plugins-official
```

What this adds is the JFrog plugin, made by JFrog and listed in the Claude plugin marketplace. Its marketplace listing gives this command as the way to install it in Claude Code.